**The paypal-best-practices skill**

`paypal-best-practices` is a skill included in the PayPal plugin for Claude. It provides PayPal integration guidance, code examples and best practices. The plugin's marketplace listing names a range of uses for it, including checkout, card fields, BNPL (buy now, pay later), Pay Later, Venmo, subscriptions, invoicing, disputes, payouts, webhooks, APMs (alternative payment methods), JS SDK v5 and JS SDK v6.